**Same error code, but my model is supported**

*I'm fairly new to this. I read that `async_tools_unsupported` means a bad model choice, yet I picked a supported model and still get a 400. The text says something "is not available for this session".*

That code covers two separate cases at session creation in Claude Managed Agents (beta), and the message tells them apart. `does not support async tools` points at a model. The wording you got, `is not available for this session`, is about availability: Anthropic doesn't offer async tools to you as the caller, doesn't offer them for this session's configuration, or has stopped offering them.

To get the session created, remove `async_tools` from the request (`asyncTools` in Java and PHP, `AsyncTools` in C# and Go). If you need the feature, contact support.